Senior investors cannot personally cover every name, deal and decision, because their hours are limited, even though their judgment is part of the firm's edge alongside proprietary data and house methods. Writing down how they work lets Claude carry their methods across more of those names, deals and decisions than they could reach by themselves, with more sources consulted on each. Anthropic makes this argument in its guide "The AI investment firm."